A small architecture firm runs drawing-review agents on self-hosted Claude Managed Agents with Docker Compose. The stack uses an extra file, `docker-compose.egress.yml`, and a custom project name. The administrator is about to restore a database backup and wants each command to act on the right stack without retyping options.

The restore procedure handles this by setting up one terminal. For a stack with extra Compose files, list every file in `COMPOSE_FILE`. The list includes `docker-compose.yml` and any `docker-compose.override.yml`, as well as the extras. The firm has no override file, so the command is:

```bash
export COMPOSE_FILE=docker-compose.yml:docker-compose.egress.yml
```

Because the stack has a custom project name, the administrator also exports that name as `COMPOSE_PROJECT_NAME`. Every `docker compose` command in the restore then runs from this terminal, where both values are set.